Six skills cover local analysis, cloud queries, pull request review, project configuration, cloud configuration, and coverage setup for Claude Code users. Local static analysis belongs to `codacy-analysis-cli`, and cloud queries belong to `codacy-cloud-cli`. Review enrichment comes from `codacy-code-review`, while `configure-codacy` and `configure-codacy-cloud` handle the two kinds of configuration and `setup-coverage` handles coverage reporting. All six are included in the Codacy plugin on the Claude marketplace.